After long brainstorming sessions, a recipe-app planning assistant asks Claude for a recap with a hand-written prompt and swaps it in for the history. On Amazon Bedrock's `bedrock-runtime` endpoint, compaction on demand summarizes a conversation through the API. It is in beta, works on supported models only, and needs the InvokeModel API rather than Converse. Anthropic's Python SDK calls InvokeModel:

```python
from anthropic import AnthropicBedrock

client = AnthropicBedrock(aws_region="us-west-2")

response = client.beta.messages.create(
    model="global.anthropic.claude-opus-4-6-v1",
    max_tokens=16000,
    betas=["compact-2026-09-04"],
    messages=[
        {"role": "user", "content": "Name the main entities for a recipe app."},
        {"role": "assistant", "content": "Recipe, Ingredient, and Step."},
        {"role": "user", "content": "Now suggest field names for Recipe."},
    ],
    compaction={"type": "summarize"},
)
print(f"Stop reason: {response.stop_reason}")
```

The SDK places the beta name in the request body. Models numbered 4.6 or lower, like this one, don't support API version `2026-10-21` on Bedrock, which the latest SDK sends by default. Install the earlier major version with `pip install -U "anthropic[bedrock]<2"`.